**Q: I followed the scheduled repository reviewer recipe, but my findings don't match the published output. The zero-division bug showed up twice. Did I break something?**

Probably not. Output from this Claude Cookbook reviewer, built on the Claude Agent SDK in Python, varies between runs. The agent may phrase findings differently, assign different ids, report extra lower-severity observations, or split one bug into several findings. The missing zero guard can arrive as a single finding or as separate `divide` and `average` findings.

The ids in `resolved`, the follow-up's list of earlier findings that no longer apply, track what the change fixed, however the reviewer split them. For proof that the follow-up continued the first review, read the fields on the `RESUME-LINK` line: `same_session`, `prior_review_id_echoed` and `recalled_findings`.